**I'm a new admin here. We have zero data retention for Claude Code, but the engineering team really needs GitHub linked to our Claude organization. Who do I even ask?**

Reach out to your Anthropic account team and tell them you want to discuss your zero data retention (ZDR) configuration. They are the right contact because the block is a restriction of ZDR. While ZDR is enabled for Claude Code, the Claude GitHub App can't be linked to your Claude organization, since the link needs Anthropic to store your GitHub connection and ZDR disallows it. Asking your GitHub organization's owners to change roles or app permissions won't get you there, and neither will reconnecting GitHub.